A Slack Connect channel is a channel shared with another organization. Adding Claude to one can set it up in Claude Tag even where Claude is off and Claude Tag read-only mode is on. This happens if Claude can't confirm that a full member of your organization added it. The channel then stores the guest policy `restrict`. The Claude Tag API, which lists channels, is in beta for Claude Enterprise organizations only.